**Juro contracts in the Claude marketplace**

Juro contracts is a listing in the Claude marketplace. What it offers is Juro's MCP server, a connection that a user adds to Claude with the "Add to Claude" button on the listing page. Once it is connected, the user can reach what Juro calls contract intelligence directly from Claude, querying contracts and working with them throughout their lifecycle. The listing's tagline reads: "Query & work with contracts effortlessly throughout the lifecycle to agree contracts faster."

The intended audience is broad. Juro addresses the server to any business user who needs to work with contracts or their data. Both halves of that description matter: a person may need the documents themselves, or may need the information held in them.

Juro names the activities that the server supports, each carried out without leaving Claude:

1. Searching and analysing contracts.
2. Building reports.
3. Creating contracts from approved templates.
4. Editing and downloading documents.

These activities combine reading with writing. Search, analysis and reporting draw on contracts that already exist in the repository, while template-based creation and editing produce new contracts or change documents. The creation feature carries a condition in Juro's wording: the contracts come from approved templates.